**"owner not in meeting" in Zoom Meeting SDK bots**

"owner not in meeting" is the failure that the Zoom plugin's Meeting SDK Bot (Linux) guide associates with a bot that never joins. The owner is the holder of the OBF ("on behalf of") token. The guide's steps are:

1. Verify that the owner has joined the meeting.
2. Increase `join_retry_attempts` or `join_retry_interval_ms`.
3. Check the start time, and do not attempt to join before the meeting starts.
4. Consider a webhook that listens for the owner's `meeting.participant_joined` event.